**I've built agent tooling myself, so I'm curious: why did HumanLayer decide a better API wasn't enough?**

Customer discovery changed the team's view. Through Q1 2025, HumanLayer talked to dozens of engineering teams building AI agents and found a gap in the agentic development loop that it hadn't accounted for. Dexter Horthy explained it in Anthropic's November 2025 article on YC startups: "Every team had rolled their own agent architecture." HumanLayer concluded, he said, that it couldn't just build a better API and "needed to help establish the patterns and principles that would let the ecosystem mature." That conclusion led Horthy to write the guide "12-Factor Agents: Patterns of reliable LLM applications."